**Isn't Claude's code execution tool Python-only? I remember it just running Python snippets.**

That describes the older `code_execution_20250522` version. The current versions of the Claude API code execution tool, starting with `code_execution_20250825`, automatically hand Claude two capabilities once the tool is in your request:

- **Bash commands**, meaning shell commands for system operations.
- **File operations**, which let Claude create, view, and edit files, including files of code.

You don't enable these one by one. Within a single Messages API request, a supported model such as Claude Opus 5.6 can mix them in any combination, for example creating a script, running it from the shell, editing it, and running it again.